While writing a sign-in listener for a Windows build, a junior programmer at an events agency sees one callback wrapped in a platform check. He assumes that he can skip it, and the compiler refuses to instantiate his class.

The callback is `onNotificationServiceStatus` in `IAuthServiceEvent`, the Zoom Meeting SDK's authentication event interface. It reports notification service status. The Virtual Method Implementation Guide in the partner-built Zoom plugin, part of Anthropic's knowledge-work-plugins repository, says that the method is Windows-only but must be implemented on Windows. Methods inside `#if defined(WIN32)` blocks are still required. He adds the declaration to his listener class with the same guard:

```cpp
#if defined(WIN32)
    void onNotificationServiceStatus(SDKNotificationServiceStatus status, SDKNotificationServiceError error) override;
#endif
```

Then he gives it a body. The parameter names can differ, but the types and order must match exactly. An empty stub is enough if the app does not need the status.